Felix, an operations engineer, wrote a chat alert that announces "someone deleted a rule by hand" whenever a removal has no larger cause attached. An organization owner objects: she only turned down a secret that a teammate had submitted.

The alert misses a case in the Claude Compliance API (`GET /v1/compliance/activities`). A `ccr_agent_proxy_rule_deleted` activity records the deletion of an agent proxy rule. With both `deleted_with_profile` and `cascade_trigger_credential_id` unset, it has two possible causes: a direct DeleteAgentProxyRule call, or a provisioning-link reject (RejectAgentProxyProvisionedCredential), where an owner rejects a credential submitted through a one-time link.

The reject also emits CcrAgentProxyProvisioningCredentialRejected, type `ccr_agent_proxy_provisioning_credential_rejected`, with the same `rule_id` in the same batch. Felix should request both types and join them on `rule_id`; a match means a reject.